The Claude Academy lesson "Why do we need AI Fluency?" sets two learning goals. The first is to understand what AI Fluency means and why it matters in today's rapidly evolving technological landscape. The second is to recognize three emerging ways in which people collaborate with AI, which the lesson names Automation, Augmentation and Agency.